Rafael administers the repositories of a game studio. He wrote a Claude Approvals rule for `engine/**` with an `if` condition and assumed that a false condition would leave those files as if no rule mentioned them.

Claude Approvals treats those files as *covered*. A rule covers a changed file when its `paths` match the file, its `mode` is `enforce`, and it has a `verdict`. Coverage holds whatever the `if` condition says, with one exception: a condition that excludes the repository's visibility removes it. Applying is a separate test, which needs the condition to be true or absent.

The difference shows in the result. If the condition is false in every rule that covers a changed file, and that file isn't protected, the check fails with a title beginning **No rule applies to**. Rafael avoids that by adding a root rule for `paths: ["**"]` that omits `if`.